Mid-conversation system messages, mid-conversation tool changes and per-message effort are three Claude Platform features that adjust a conversation in progress while the prompt cache is preserved. The first adds a system instruction and leaves the top-level system prompt and the cached prefix before it unchanged. The second offers or withdraws tools with no edit to the tools array. The third uses a per-message `output_config` to set a different effort level, which controls how many tokens Claude spends on a response, for later turns.